**Q: If my status line script crashes or hangs, will our Claude Desktop users get an error popup?**

They won't see an error. In Claude Desktop on third-party (3P), the status line above the message box disappears when the program you installed does any of these:

* Exits with a code other than 0, even if it printed a line first
* Prints nothing
* Takes longer than 10 seconds, at which point Claude Desktop stops the program and anything it started

The next successful run brings the line back. Runs happen at set moments, such as when Claude finishes a turn or the app regains focus, with no timer between them. To investigate a line that stays missing, search `main.log` in the logs directory on the user's device for `sessionStatusLine`. A run that printed nothing isn't logged.